**Which outgoing events get extra retries**

A lost approval or a lost tool result leaves its call hanging in a Claude Managed Agents session with async tools, so those two kinds of event get persistent delivery in the Python reference client. They share one sending function, which keeps the retry setting in one place. The user's instruction at the start of a turn is posted with the plain `client.beta.sessions.events.send` method and no per-request option. For the replies, the setting is `max_retries=100`, applied through `with_options`.

```python
reply = {"type": "user.tool_confirmation", "tool_use_id": call.id, "result": "deny"}
client.with_options(max_retries=100).beta.sessions.events.send(session.id, events=[reply])
```